**Interview question with a model answer: migrating a code reviewer to Claude Opus 4.8**

*Question.* Your review bot was tuned on an earlier model. On Claude Opus 4.8 it reports a smaller share of the bugs in your test set. What do you conclude, and what do you change?

*Model answer.* I would not call it a regression straight away. Claude Opus 4.8 is the stronger bug finder, with higher recall and higher precision than prior models in internal evals. A fall in measured recall, the share of real bugs that get reported, is more likely an effect of the harness around the model.

What I change depends on the pipeline. If a later stage verifies, deduplicates, or ranks findings, I tell the model outright that at the finding stage its job is coverage and that filtering is not its task. Moving confidence filtering out of that step often helps. I would add the recommended point that surfacing a finding that gets filtered out later beats silently dropping a real bug, and request the data the later stage needs:

```text
For each finding, include your confidence level and an estimated severity so a downstream filter can rank them.
```

If the model has to filter itself in a single pass, I drop qualitative words like "important" and give it a concrete line:

```text
report any bugs that could cause incorrect behavior, a test failure, or a misleading result; only omit nits like pure style or naming preferences.
```